With his input checks written, a platform engineer at a university lab reaches the next question: what should his Claude Code plugin command say for the case where everything checks out?

The `build-env.md` example in the command-development skill of the plugin-dev plugin (anthropics/claude-plugins-official) has a block for exactly this case. It follows checks on the environment argument, the build script and the configuration file:

```markdown
If all validations pass:

**Configuration:** @${CLAUDE_PLUGIN_ROOT}/config/$1.json

**Execute build:** !`bash ${CLAUDE_PLUGIN_ROOT}/scripts/build.sh $1 2>&1`

**Validation results:** !`bash ${CLAUDE_PLUGIN_ROOT}/scripts/validate-build.sh $1 2>&1`

Report build status and any issues.
```

The `@` reference loads the JSON configuration for the environment given as `$1`. Two plugin scripts follow, `build.sh` and then `validate-build.sh`, each passed the same argument with `2>&1` appended. The block ends by asking Claude to report the build status and any issues.